**Tripwire tests in anthropic-sdk-typescript**

The tripwires in anthropics/anthropic-sdk-typescript are tests that guard hand-written lists of generated fields against a missed member. The repository's CLAUDE.md identifies the existing ones as:

- the `Record<keyof …, true>` constants in `tests/api-resources/MessageStream.test.ts`
- the `Record<keyof …, true>` constants in `tests/api-resources/BetaMessageStream.test.ts`
- `tests/lib/TracksToolInput.test.ts`

The guide counts it as a common mistake to hand-list generated fields with no tripwire in a place where a missed member would cause a bug.